**I've built in Framer for years and like to finish things by hand. My understanding is that with the Framer plugin for Claude I can still polish the result in the editor and hit publish myself. Is that correct?**

That's correct. The Framer plugin's listing in the Claude marketplace gives you a choice at two points. While the work is in progress, you can keep iterating with your agent, the assistant doing the work in your chat, or you can open Framer to review and refine the result in its visual editor. When you're ready to publish, you can publish the changes yourself or ask the agent to publish them for you. Finishing by hand in the editor and publishing on your own is one of the paths the listing describes.